Months ago, a developer pasted a test key into the shared environment file of a laundromat chain's customer-text responder. The Python service now runs on ECS with its own container credentials, creates its client without passing any credentials, and is expected to sign requests as that role. It doesn't.

The beta `AnthropicAWS` client for Claude Platform on AWS resolves authentication in a fixed order. The `ANTHROPIC_AWS_API_KEY` environment variable is step 4, and the default AWS credential provider chain, which includes ECS container credentials, is step 5. With the variable set and nothing passed at creation, the client sends an `Authorization: Bearer` header instead of signing with AWS Signature Version 4 (SigV4).

Removing the variable from the environment lets resolution fall through to step 5 and SigV4:

```bash
unset ANTHROPIC_AWS_API_KEY
```